**Imports for a Claude message batch program in Rust**

Code that builds batch entries, checks a batch's status and matches on its results needs types from two modules of the Claude API Rust SDK. The enum that says why a message stopped, `StopReason`, comes from `anthropic::types::messages`. The four types specific to the Message Batches API, covering entries, their params, processing status and results, are one level deeper in `anthropic::types::messages::batches`.

```rust
use anthropic::types::messages::batches::{
    BatchCreateRequest,
    BatchCreateRequestParams,
    MessageBatchProcessingStatus,
    MessageBatchResult,
};
use anthropic::types::messages::StopReason;
```